A studio that builds museum audio guides prototyped on the Claude API, where its `play_exhibit` function always had its arguments checked against a schema. Three museums have now signed, one on AWS, one on Google Cloud and one on Microsoft, and the lead developer has budgeted a week to write a fallback validator for each.

That week may be spent elsewhere, because strict tool use, the `strict: true` setting that makes Claude's tool inputs follow a JSON Schema, is offered beyond the Claude API. On AWS, it is available through Amazon Bedrock, Amazon Bedrock (bedrock-runtime) and Claude Platform on AWS. Google Cloud customers get it through Claude Models on Google Cloud, in both the Anthropic managed and Google managed forms. Microsoft Foundry supports it too. Its status is stable on each of these platforms.